An intern at a brewery software company is wiring up an agent that checks fermentation records. Out of command-line habit he writes file locations as `./batches.csv` or simply `batches.csv`, and his reviewer flags the line.

The reviewer is right about Claude Managed Agents (beta, header `managed-agents-2026-04-01`). The `mount_path` of a file resource, which sets where an uploaded file shows up in the session's sandbox, should be an absolute path, meaning one that starts with `/`. The corrected Python SDK entry for the session's `resources` array, where `file` is the upload result, reads:

```python
{
    "type": "file",
    "file_id": file.id,
    "mount_path": "/batches.csv",
}
```

The leading slash does not point at the sandbox's filesystem root. The path is still rooted under the session's uploads directory, so the agent reads this file at `/mnt/session/uploads/batches.csv`.